A chat front end built on Claude Managed Agents (beta) has to pass along what a user types and also learn what is happening in the run. Both needs are met by the same object. The application sends user messages in, along with tool results, and receives a stream of events coming back out. The object at the center of this two-way exchange is the Session, a run started with `POST /v1/sessions` that references an agent config created earlier.